**Least privilege in the Binder Gauntlet cluster setup**

Binder Gauntlet's cluster guide, in Anthropic's anthropics/life-sciences repository, describes a least-privilege setup for running binder design steps on Kubernetes from Claude Code. The identity the session uses is scoped to one namespace and has no node access. No pod carries a service-account token, which each Job ensures with this setting:

```yaml
automountServiceAccountToken: false
```

No secrets are mounted either, and the guide's reason is that no step needs one.